The `cold-start-interview` skill of the employment-legal plugin, part of Anthropic's claude-for-legal GitHub repository, runs the plugin's first-time setup and then tells Claude how to close it. Once the configuration is written, Claude is instructed to tell the user where it is stored:

```
~/.claude/plugins/config/claude-for-legal/employment-legal/CLAUDE.md
```

The scripted closing describes this as "a plain text file you can read and edit directly" and adds that anything the user answered during the interview can be changed.